**The three `org_data_export_*` compliance activities**

`org_data_export_started`, `org_data_export_completed` and `org_data_export_accessed` are activity types in Anthropic's Compliance API feed, listed with `GET /v1/compliance/activities`. Each one marks a different event in an organization data export:

- `org_data_export_started`: the export was started.
- `org_data_export_completed`: the export was completed.
- `org_data_export_accessed`: the export file was accessed or downloaded.

In the response's `data` array they appear as the objects `OrgDataExportStarted`, `OrgDataExportCompleted` and `OrgDataExportAccessed`.